# Troubleshooting: path allow-lists and the Claude Science desktop app on Windows

This entry covers the standalone Claude Science desktop app, which has closed now that Claude Science is in Claude.

**Problem.** A path-based allow-list includes the app's program folder, `%LOCALAPPDATA%\Programs\ClaudeScience`, but components of the app are still not covered.

**Cause.** The app doesn't run everything from its program folder. It unpacks components that it runs, such as the app window engine and the sandbox launcher, under the data folder.

**Fix.** Allow both the program folder and the data folder. The default data folder on Windows is `%USERPROFILE%\.claude-science\`. Sign-in tokens and the shared package environment stay under it regardless of the data directory, which is the place for the member's work and is the same folder unless another is set.

**Related problem.** A search of machine-wide installs doesn't find the app.

**Cause.** The installation is per user. The app registers under the signed-in user's **Settings > Apps > Installed apps**, not for the whole machine.

**Locations to check for each user**

| Location | Contents |
| - | - |
| `%LOCALAPPDATA%\Programs\ClaudeScience` | The program |
| `%LOCALAPPDATA%\ClaudeScience` | Launch logs and state |
| A folder under `%LOCALAPPDATA%` | Sandbox state |
| `%USERPROFILE%\.claude-science\` | Sign-in tokens, the shared package environment, and work stored there |

Finding `%LOCALAPPDATA%\ClaudeScience` after an uninstall is expected. Removal through Windows **Settings**, `claude-science uninstall` or the uninstall entry's `QuietUninstallString` takes away the program and sandbox state, and leaves that folder and the data directory behind.